`Anthropic::APIRequest` and `Anthropic::APIResponse` show how the Anthropic SDK for Ruby writes public value objects. They are plain classes with explicit readers, and those readers are declared in all three surfaces of the gem: the Ruby in `lib/`, the Sorbet signatures in `rbi/` and the RBS signatures in `sig/`. The SDK avoids `Data.define` and `Struct` for this job because language servers and both type checkers, Sorbet and Steep, cannot see the members that those constructs synthesize.